**Q: An outside contributor tagged @claude on our issue and the run failed. How do I let her in without giving her write access to the repo?**

That failure matches the Claude Code GitHub Action's write access check. On issue and pull request events, whoever triggers the run must have write access to the repository.

To make an exception for specific people, do two things together on the `anthropics/claude-code-action` step: set the `allowed_non_write_users` input, and pass your own `github_token` input. The exception calls for both, so don't stop after the first.

This check concerns events that a user authors. Events with no user author, a `schedule` trigger for instance, skip it. A separate check that rejects bots not listed in `allowed_bots` still applies on every event.